**Old `budget_tokens` config reused on Claude Opus 5.5: will it go through?**

*We keep our Claude API settings in a shared config file that caps reasoning with `budget_tokens`. Before I point it at Claude Opus 5.5, is that going to be accepted, or quietly ignored?*

Neither: the request is rejected with an HTTP 400 error. Claude Opus 5.5, Claude Opus 5.6 and Claude Sonnet 5.6 accept exactly one thinking setting, adaptive thinking. A `thinking` value that uses `budget_tokens` returns a 400 on these three models, and so does `disabled`. Change the config entry to the adaptive form:

```python
thinking={"type": "adaptive"}
```

Removing the `thinking` entry also works, since these models run with adaptive thinking when the parameter is absent. Keep the `budget_tokens` form only for older models, those before Opus 4.6 and Sonnet 4.6.